Shifts on a factory floor run long, and so do conversations with the maintenance assistant a developer built on the Claude API. His code has two workarounds. At shift change it rewrites the system prompt with new instructions, and when the history grows it swaps old turns for a summary. He is moving to a Claude model with preserved thinking.

Both workarounds must go. On models with preserved thinking, rebuilding the system prompt or tools, summarizing earlier turns in place, or editing earlier messages invalidates every later thinking block, the reasoning Claude returned in its turns. The request can get a 400 error.

Claude Platform offers two replacements. The shift-change instructions become a mid-conversation system message, leaving the original system prompt intact. The growing history is left to server-side context management instead of his in-place summaries.